The **Appearance** tab is one of two places in the Claude Console where you set the homepage of a Sign in with Claude OAuth app (beta). The other is the **Prove your domain** step. A homepage must be set before you publish, and it must sit on a domain of your own, which rules out a hosting service's shared domain. You also need the ability to edit that domain's DNS records, except when your organization has proven the domain already.